Marcus writes documentation for a robotics startup and works inside VS Code. He tried to send his edits up for review from the editor, and the reply was that nothing had been committed or pushed.

The command involved is Claude Code's `/ship`, which opens a pull request, has Claude review the change, and keeps Claude working on the pull request afterward. In VS Code and the Desktop app, its message can say `didn't commit or push anything`. Besides the causes that apply elsewhere, causes in those two places also include sandboxing being turned on and some hooks.

If sandboxing or a hook is the cause, Marcus does three things:

1. Commit on a branch other than the default branch.
2. Open the pull request himself.
3. Run `/ship` again with the same arguments.

For any other cause, he takes the step that fits that case and then reruns `/ship` the same way.